# Decision guide: which Compliance API activity answers the question?

The endpoint `GET /v1/compliance/activities` returns hundreds of activity types, and the `activity_types[]` parameter narrows the list. This guide matches common questions about access to an organization with the type to request.

| Question | Activity type | Field to read |
|---|---|---|
| Was an identity provider connection added to the parent organization? | `org_idp_connection_created` | `idp_connection_id` ("idpc_01Ab...") and `display_name`, the name the administrator chose |
| What was an IP range before someone edited it? | `org_ip_restriction_updated` | `previous_ip_range` |
| Was an invite link generated? | `org_invite_link_generated` | no type-specific field |
| Was the invite link turned off? | `org_invite_link_disabled` | no type-specific field |
| Was the invite link replaced? | `org_invite_link_regenerated` | no type-specific field |
| Was a particular invite viewed? | `org_invite_viewed` | `invite_id`, the invite's tagged ID |
| Were the organization's invites listed? | `org_invites_listed` | no type-specific field |
| Did an admin approve a request to join? | `org_join_request_approved` | no type-specific field |

Some of these rows need care. To learn why an old invite link stopped working, request both the disabled and the regenerated types, because regenerating a link invalidates the one before it. To trace a specific invite, choose `org_invite_viewed`, since only that one of the two invite-access types identifies an invite. For IP restrictions, expect `previous_ip_range` only on updates where the range itself changed; every other update leaves it absent.

Each type in the table also includes `actor`, along with the optional `id`, `created_at`, `organization_id` and `organization_uuid`.